**Inputs and outputs of `get_customer_info`, `get_order_details` and `cancel_order`**

`get_customer_info`, one of three tools in the Claude Cookbook customer service agent recipe (April 3, 2024, Python, Claude API), requires a string `customer_id` and returns the customer's name, email and phone number. `get_order_details` requires a string `order_id` and returns the order ID, product name, quantity, price and status. `cancel_order` also requires a string `order_id`, and it cancels the order that the ID identifies. Each tool has exactly one parameter.